# Troubleshooting Claude for Outlook: behavior that looks broken

These entries cover the Claude for Outlook add-in. Most describe intended behavior.

**Claude works on the open email but cannot search, triage, or read a whole thread.**
One cause is missing Microsoft Graph consent. Microsoft Graph is the interface the add-in uses for anything that spans a mailbox or calendar. Search, triage, whole-thread reading, free/busy lookups, and move or flag actions all need that consent and don't work without it. In an organization, an administrator can grant it once for everyone.

**Claude does not work in a shared mailbox or one opened as a delegate.**
Neither kind of mailbox is supported. Claude searches, triages, and moves mail only in your own mailbox.

**No warning appeared when you selected Send.**
The add-in does not use Outlook's Smart Alerts, so it does not check or hold a message or invite at the moment of sending. Ask Claude to review the draft before you select Send.

**Earlier chats are missing on another computer, in another browser, or in Excel.**
Chat history lives in the local browser's IndexedDB storage and is not synced across devices or browsers. It is specific to the add-in surface, user ID, and organization ID together, which keeps Excel and Outlook histories apart.

**Chats vanished on the same device.**
Signing out of Claude in Outlook, or clearing all chat history from Settings, deletes the history and also what Claude learned about your writing. Clearing browser data clears the local store too.

**History is still there after a reinstall.**
Neither reinstalling the add-in nor switching between Claude add-ins removes it. Clear it from Settings.